**Q: Our decisions tend to get hashed out in chat and then repeated over email. Will the enterprise-search `search` skill show me the same thing twice?**

The skill is written to avoid that. In Anthropic's enterprise-search plugin, the `search` skill includes a deduplication step that tells Claude to identify the same information appearing across sources, and its own example matches your case: a decision discussed in chat and confirmed by email. Claude is to group related results together instead of showing duplicates. When several versions of the same information exist, it should prefer the most authoritative or complete one. Deduplication shares a step with ranking, after the parallel searches have run and before the unified answer is presented.